Refusal handling still belongs in C# code after server-side fallback has been turned on, because some declines are never rescued:

```csharp
if (response.StopReason == "refusal") { /* the refusal stood */ }
```

A different model answers within the same call only if the decline falls in a category with a recommended fallback, and every other category keeps its refusal. This is how `Fallbacks = new Default()` behaves in the Anthropic C# SDK. It needs `Betas = ["server-side-fallback-2026-07-01"]` on the beta messages call, on either the Claude API or Claude Models on Google Cloud (Anthropic managed), the only platforms where it is documented.